**`--tool-arg` without a placeholder in an MCP Inspector load test**

`--tool-arg` values that contain no placeholder get their type from the tool's `inputSchema`, the schema describing the tool's arguments. The MCP Inspector applies the same rule in a `--load` run as in a single `tools/call`. If the schema types `zip` as a string, the command below sends `"10001"`, a string, to that property.

```bash
mcp-inspector --cli <server> --method tools/call --tool-name lookup \
  --tool-arg zip=10001 --load --load-requests 1000
```